It is tempting to wave through a speed-up that looks purely mechanical, such as turning on caching, switching to streaming or setting a limit in a Claude API application. A faster timing for one request says nothing about quality, however, and workloads differ from one another. Only the project's eval, run on the workload in question, can show that answer quality held. Describing any of these three changes as harmless before that evidence exists is the failure mode known as "calling a change free or safe".